# `billing_policy` on the token-counting endpoint

`billing_policy` is an optional Claude API body parameter that declares which organization is billed when the body is sent to `/v1/messages`. The beta `POST /v1/messages/count_tokens` endpoint accepts it for one reason: it lets a developer count the tokens of the exact body that will later be sent. Beyond that, the counting endpoint ignores the parameter. Counting tokens bills nobody, so the counting request requires no user profile.